**Working with individual dispositions in Zoom Contact Center**

Creating a disposition through the Zoom Contact Center API means a POST to `/contact_center/dispositions` (`createDisposition`), and a GET to that path returns the list (`listDispositions`). An existing disposition is reached at `/contact_center/dispositions/{dispositionId}`, where `getDisposition` is the GET, `updateDisposition` is the PATCH and `deleteDisposition` is the DELETE. Together with the operations for disposition sets, they bring the total to 10 in the tag that the Zoom plugin's rest-api reference (anthropics/knowledge-work-plugins) calls Dispositions.